A bookkeeper for a pet supply store wants to ask Claude about purchase orders and returns while closing out the month. She only needs to look things up, and she would rather not have the ability to alter an order or a stock count by accident. She wonders how she logs in and whether she can keep the connection to viewing only.

ShipHero MCP, the Claude marketplace plugin that links Claude to a ShipHero account, puts that decision in the authorization step. She signs in with her ShipHero credentials and then chooses one of two levels: read-only or read-write. Read-only suits her, because actions such as updating orders, adjusting inventory and processing returns come with the optional write access. A colleague who needs to make those changes would select read-write during authorization instead.